While reviewing a Putnam-style linear algebra proof, a teaching assistant notices that the hardest step is dispatched in a single sentence. It seems too easy, but she cannot say what is wrong.

The math-olympiad skill in Anthropic's `anthropics/claude-plugins-official` repository has a check for this, verifier pattern #40, one of the numbered attacks that its verifier agent runs on a proof. The pattern asks whether any step is a "one-line lemma". If one is, the verifier extracts the general form of the statement being used and looks for a 2×2 counterexample to it. A false general form does not end the check. The verifier then has to find what special structure saves this particular instance, since the step cannot rest on a general statement that fails.